**Q: Which auth header goes on a pause request to a self-hosted Claude Managed Agents server? I've seen both `x-api-key` and a Bearer token mentioned, and I'm not sure which one applies to me.**

It depends on the credential you hold. A server has no single sign-on by default, so the default is the server API key in the `x-api-key` header. With a single sign-on token, send `Authorization: Bearer $ANTHROPIC_AUTH_TOKEN` instead of `x-api-key`. A token-based pause looks like this:

```bash
curl "$ANTHROPIC_BASE_URL/v1/agents/agent_local_011CYm1BLqPXpQRk5khsSXrs/pause" \
  -sS \
  --fail-with-body \
  -X POST \
  -H "Authorization: Bearer $ANTHROPIC_AUTH_TOKEN" \
  -H "anthropic-version: 2026-10-21" \
  -H "anthropic-beta: managed-agents-2026-04-01"
```

Make the same substitution in your later requests, such as unpausing. If your server does use single sign-on, its settings can refuse the server API key.